**Questions and answers: models and effort in Claude Code 2.1.284**

All of the changes below came with Claude Code 2.1.284 on September 28, 2026.

**Which Sonnet model became the default?**
Claude Sonnet 5.5 did, on the Anthropic API. Its model ID is `claude-sonnet-5-5` and its context window is 1M.

**What did Claude Sonnet 5.5 cost at release?**
The listed price was $2/$10 per Mtok (million tokens), and cache reads were $0.20/Mtok. The cache-read figure belongs to Claude Sonnet 5.5; other models have their own cache-read prices.

**Does turning on Ultracode push effort to xhigh?**
It stopped doing so in this release. Ultracode was split out as a separate toggle in `/effort`, and once switched on it stayed on at whatever effort level was selected.

**How is Ultracode switched?**
In `/effort`, press Tab, or run `/effort ultracode [on|off]`. The VS Code extension received an on/off switch beneath its Effort slider, and its model pill showed "· Ultracode" at any effort level. The slider's arrow and Tab keys in `/effort` also became rebindable in `keybindings.json` through the `effortSlider:decreaseEffort`, `increaseEffort` and `toggleUltracode` actions.

**Can a Claude Tag channel keep up with new models without someone reselecting one?**
Yes. Claude Tag added model family choices, for example "Opus (latest)", which track the newest model in the family. The choice was offered at three levels: a single thread, a channel's default and a person's DM.